**Where NetSuite and Infor M3 records get their time zone**

For Infor M3, the zone is taken from the server clock, `ARS200MI_ServerTimeZone`, or from the M3 source-clock row in the plant's `## Plant context` setup block. For NetSuite, the account's company preference comes first, with the NetSuite source-clock row in that same block as the fallback. These lookups exist because each row of the joined dataset must have a zoned timestamp, `as_of`, under the consolidated-dataset contract. They are carried out by `data-consolidate`, the data-joining skill in the Claude for Manufacturing plugin.